`{"budget": null}`, sent as the body of `POST /v1/sessions/$SESSION_ID`, removes the spend cap from a Claude Managed Agents session entirely (beta `managed-agents-2026-04-01`). The removal is one-way. After it, that session can never have a budget added again. The cURL request is:

```bash
curl -X POST https://api.anthropic.com/v1/sessions/$SESSION_ID \
  -H "Content-Type: application/json" \
  -H "x-api-key: $ANTHROPIC_API_KEY" \
  -H "anthropic-version: 2026-10-21" \
  -H "anthropic-beta: managed-agents-2026-04-01" \
  -d '{ "budget": null }'
```